**Computer use and browser use: two matching caching considerations**

Computer use and browser use are treated alike by prompt caching on the Claude API. Each has two considerations. First, screenshot presence affects the messages cache, the last level in the `tools` → `system` → `messages` prefix hierarchy. Second, the `cache_control` marker that sets a cache breakpoint belongs on the toolset entry itself:

```json
"cache_control": { "type": "ephemeral" }
```

For both toolsets, the marker is not accepted inside a member's `configs` entry.